**Q: Beyond the chat message and the Excel file, report-builder makes a report page. I assume that's a markdown file unless I say otherwise?**

That assumption is mistaken. The report-builder skill in Anthropic's Small Business plugin tells Claude never to default to a markdown file. After the chat summary and the XLSX workbook, Claude is to look up the owner's stored `Output preference` in the `## Business context` block and deliver the report page in that format. This is a shared style guide rule, kept in `../../shared/artifact-style.md`. Markdown is one of the available preferences, but the default is a visual HTML page.

The report page is an addition to the chat summary and the workbook. It never replaces either one.